Rosa runs a small translation agency and uses Claude every day. She wants it to work with websites as they are right now: look things up, read pages, and click around on them. Browsing the Claude marketplace, she finds TinyFish, a plugin listed at claude.com/marketplace/plugins/tinyfish-connector with an "Add to Claude" button.

The listing says that TinyFish gives Claude a cloud browser and a web agent to search, read, and operate the live web. A cloud browser is one that runs remotely, and the web agent is the part that carries out tasks on websites. The plugin covers browser automation, web scraping, web search and fetch, so Rosa's three needs of finding, reading and acting on pages all fall within one plugin.